**Q: Suppose I misjudge which Claude tiers belong in my model × effort grid. Will the search correct me?**

That depends on the direction of the mistake. If you included a tier that didn't belong, the staircase walk (the pass/fail path through the grid) limits the damage: the entry probe is that tier's cheapest cell, and a fail prunes a whole effort column.

If you excluded a tier that should have competed, nothing flags it. The only thing that can catch the error is the on-fail extension trigger. It fires when the top row's low-effort cell fails and that row's passing cells price near the tier above the grid, and it has you probe that tier's low-effort cell before stopping.